**When a computed domain list turns out to have no items**

A program that builds web tool settings from user input may end up with zero domains. Sending that empty array to Claude Managed Agents (beta header `managed-agents-2026-04-01`) gets a 400 `invalid_request_error`, since the API considers it ambiguous and asks for at least one domain or null. If no restriction is intended, the program should drop the field or send `null`, as this Python entry does by dropping it:

```python
{"name": "web_fetch"}
```

The rule covers `allowed_domains` and `blocked_domains` on `web_search` and `web_fetch`.